If Claude API requests start returning 429 errors of type `rate_limit_error` following a sharp rise in usage, one possible cause is the API's acceleration limits. This behavior dates from August 11, 2025 and might affect some customers. Error handling written earlier may expect a 529 `overloaded_error`, which is what comparable situations previously returned.